**Removing a developer's seat or account: effect on local Claude Code data**

Removing a developer's seat or account from a Claude organization deletes nothing on that developer's computer. Claude Code (local mode), meaning sessions in the terminal or in the Code tab of Claude Desktop, stores session data on each developer's machine, and that data stays there after offboarding. In a Claude Enterprise organization set up with the HIPAA configuration, securing and deleting this local data is the organization's responsibility. An administrator can remove all of it by wiping the computer with the organization's device management tool.